**Version header on Create Workspace Member: required or not?**

It's optional. The Claude API's beta Create Workspace Member endpoint (`POST /v1/organizations/workspaces/{workspace_id}/members`), which adds a user to a Workspace, accepts a header named `anthropic-version` whose value is a string. The parameter is marked optional, so the endpoint does not list it as something you must supply.

Anthropic's example request for this endpoint does include it, with the value `2026-10-21`. In curl, that header is written as:

```bash
-H 'anthropic-version: 2026-10-21'
```

The same example request also sends a `Content-Type: application/json` header and an `Authorization` header carrying the key as a Bearer token.